**Will a cloud migration leave the feature behind?**

After an acquisition, a real estate valuation app has to move from calling Anthropic directly to its new parent's cloud account, and the cloud hasn't been chosen yet. The app depends on the model working through comparable sales before it gives a number, so the developer asks whether that survives the move.

That capability is Claude's thinking feature, and its status is stable on each of these platforms:

- Claude API
- Amazon Bedrock
- Amazon Bedrock (bedrock-runtime)
- Claude Platform on AWS
- Claude Models on Google Cloud (Anthropic managed)
- Claude Models on Google Cloud (Google managed)
- Microsoft Foundry

AWS, Google Cloud, and Microsoft options all appear, so thinking's status doesn't rule any of them out. Saved thinking blocks can be sent to another platform unchanged; the API drops, without billing, any block the model can't read.